Seven days is how long Claude Code can go without asking a stdio server whether it supports Model Context Protocol (MCP) revision 2026-07-28. One example of a trigger is a server that exits when Claude Code asks it about the revision. This skipping can happen when you have set neither `auto` nor `legacy`, meaning that the `MCP_PROTOCOL_NEGOTIATION` environment variable is unset.